**When an HTTP hook allowlist passed through the Agent SDK has no effect**

If an Agent SDK application supplies a list of permitted HTTP hook URLs and Claude Code doesn't apply it, check which option carried the list. A non-empty list delivered in the `managedSettings` option is disregarded by Claude Code. The place for it is the SDK's `settings` option. This applies to the `allowedHttpHookUrls` key, whose value is an array of URL patterns with `*` as a wildcard, such as `https://hooks.example.com/*`.